**Listed in "My Add-ins" but no ribbon button**

An Office app can show the Claude Office add-in under "My Add-ins" while giving it no button on the ribbon. A possible cause, according to the debug command in Anthropic's claude-for-msft-365-install plugin, is that the add-in's manifest leaves that app out of its host declarations. Inspecting only one place is not enough, since the manifest has two: the admin should look at the top-level `<Hosts>` list and also at the `<Hosts>` list nested under `<VersionOverrides>`.